If an organization is HIPAA-ready, or if it has customer-managed encryption keys, it can't enable per-user session and token counting for Claude Desktop. Other organizations with a third-party (Desktop 3P) deployment can, but nothing is counted until they opt in, because the default is off. Once enabled, the counting spans the Claude and Code tabs of the app. This feature of the Enterprise Admin Console is called usage analytics.